**Fixing `Client does not support tool capability`**

`Client does not support tool capability`, thrown by the MCP Apps SDK when an `App` has declared no `tools` capability, has two fixes. One is to register the app tool (a tool that lets Claude change the MCP App's view) before `connect()`. The other is to pass `{ tools: { listChanged: true } }` as the second argument to the `App` constructor, shown here in TypeScript:

```ts
import { App } from "@modelcontextprotocol/ext-apps";

const app = new App(
  { name: "Shopping list", version: "1.0.0" },
  { tools: { listChanged: true } }
);
```